**From "our customers should pay" to a saved connection**

A support-automation vendor wants each client company's Claude organization to be charged for the Claude API calls made on its behalf. Getting there takes a single consent step: the client approves the vendor's OAuth app once. That approval ties the client's organization to a user profile, the vendor's record for that client, and the vendor stores the resulting connection. The Claude Platform feature that provides this arrangement is Linked billing, which is currently a beta.